**Controlling skills that come from MCP servers in Claude Code**

An administrator may want to decide, for the whole organization, whether Claude Code uses skills supplied by MCP servers that are not connectors. That on-or-off choice is made in managed settings, which are the settings the organization deploys, and user, project, and local files are not valid places for it. The key that carries the choice is `disableDirectMcpSkills`.